Marta runs the web side of a small podcast studio. Editors keep asking for a button that sends an audio clip off and gets the words back in the same request. She writes JavaScript and wants the smallest server she can start from.

The Zoom plugin's scribe skill has one. The plugin sits in the partner-built section of Anthropic's knowledge-work-plugins GitHub repository, and its "Fast Mode Node Example" is a minimal Node.js backend proxy for synchronous transcription, meaning the server waits for Zoom's answer before replying to the caller. It relies on three packages: `express` for the web server, `multer` for file uploads and `jsrsasign` for signing the JSON Web Token (JWT) that authenticates calls to Zoom.

```js
import express from 'express';
import multer from 'multer';
import { KJUR } from 'jsrsasign';

const app = express();
const upload = multer({ storage: multer.memoryStorage() });
app.use(express.json());
```